Can a connector get a second review after Anthropic declines to enable its **Continue with Claude** dialog box (beta)? Yes, a declined connector can be submitted for review again. To learn the reason for the decision, ask Anthropic support at https://support.claude.com/en/articles/9015913-how-to-get-support. In the Claude Console you recognize this outcome by the value **Not approved** in the connector row's **Sign-up with Claude** column.